**What the Anthropic-managed `xlsx` skill takes care of**

The `xlsx` skill, managed by Anthropic and used through the beta Messages API together with the code execution tool, deals with Excel-specific formatting and formulas on its own. The user only describes the workbook in ordinary language. In the Claude Cookbook Skills tutorial (October 14, 2025, default model `claude-sonnet-4-6`), a single prompt lists income and expense figures for a monthly budget and requests formulas for total income and total expenses, a net savings formula (income - expenses), properly formatted currency, professional headers, and a simple column chart comparing income with expenses.